One request shape can work both on Claude models that think by default and on those that think only when asked. The Messages API has adaptive thinking (Claude choosing whether and how long to reason) on by default, and wherever it starts off, setting `thinking` to `{"type": "adaptive"}` enables it. Going the other way is less universal. Switching thinking off takes `{"type": "disabled"}`, a value that works only on models that accept it.